**Files or stream: two routes to evidence in openshell-policy**

With OpenShell 0.1.2's docker driver, the sandbox supervisor writes no OCSF JSON log files, so the openshell-policy reference in anthropics/claude-quickstarts relies there on `agentpolicy collect-audit`, which follows the gateway's stream. A second route exists for setups where the supervisor does produce files, at `/var/log/openshell-ocsf.*.log` with `ocsf_json_enabled`. Those records can be loaded and stored like the streamed ones, with duplicates removed by comparing `metadata.uid`. The command for that route is `agentpolicy ingest-ocsf`.